**Removing someone from the org without the Console**

*Offboarding script. Need to list the people in our Anthropic org and drop one. I searched for a "members" accessor on the organization and found nothing.*

The resource is named `users`. In Claude's Admin API, organization members live at `/v1/organizations/users`, and the Python SDK reaches them through `client.beta.organization.users`, which has `list`, `update` and `remove`. Listing looks like this:

```python
for member in client.beta.organization.users.list(limit=10):
    print(member)
```

In Python, `limit` sets the page size and the iterator fetches further pages automatically. The `ant` CLI has the matching commands `ant beta:organization:users list`, `ant beta:organization:users update` and `ant beta:organization:users remove`. The word `members` does appear in the Admin API, but for workspace membership (`client.beta.organization.workspaces.members`). For your offboarding case, `users.remove` is the call.